**Is Claude for Government telemetry anonymous? And does Claude for Microsoft 365 need anything extra from our collector?**

It isn't anonymous. Every telemetry record that Claude for Government products send to your agency's OpenTelemetry collector identifies the member. The collector is the one whose base address an administrator enters in **Telemetry endpoint** on the admin portal's **Config** page.

Claude for Microsoft 365 does bring one additional requirement: the collector must also accept cross-origin requests from your agency's Claude for Government host. If members use Claude for Microsoft 365, configure the collector to allow those requests, on top of making it reachable from members' networks.